On call for a museum audio-guide app, an engineer needs to see from her terminal which automated identities and pipeline trust settings exist in the company's Anthropic organization. Writing a program for a one-time look seems excessive.

The `ant` CLI covers this through the Claude Platform Admin API. Service accounts and workload identity federation have three command groups, `ant beta:organization:service-accounts`, `ant beta:organization:federation:issuers` and `ant beta:organization:federation:rules`, and each takes `create`, `list` or `archive`. They need an `org:admin` OAuth token, not an API key, so she logs in under a dedicated profile:

```bash
ant auth login --profile admin --scope "org:admin" --base-url https://api.anthropic.com
ant profile set base_url https://api.anthropic.com --profile admin
unset ANTHROPIC_BASE_URL   # otherwise a proxy or gateway named there gets the admin token
export ANTHROPIC_AUTH_TOKEN=$(ant auth print-credentials --profile admin --access-token)
ant beta:organization:service-accounts list
ant beta:organization:federation:rules list
```

With `ANTHROPIC_API_KEY` also set, the CLI uses the key instead. The token is short-lived; on a 401 she re-runs the export. Afterwards she unsets the token, reactivates her earlier profile and restores `ANTHROPIC_BASE_URL` if it was set.